**Where to find connector file counts, tagged requests and plugin IDs (PHP)**

How many files were uploaded or downloaded through connectors became part of user analytics on 2026-12-18, in version 1.23.0 of the Anthropic PHP SDK. That version also put the number of tagged requests per user into the analytics users report. Identifying a plugin by its ID came two days sooner, on 2026-12-16 with version 1.22.0, in organization plugin analytics.